A QA tester grades his company's knowledge-base assistant by exact string comparison. Nearly everything fails, because "click Add, then fill in values" never equals the reference sentence word for word.

An LLM-as-judge prompt, in which a model grades the answer, fits better. In the Claude Cookbook guide "Retrieval augmented generation" (Python), the prompt sent to Claude Sonnet 5.5 contains three inputs:

```
Question: {query}
Correct Answer: {correct_answer}
Generated Answer: {generated_answer}
```

The instructions tell the judge to pay attention to the substance of the answer and to ignore minute details. Small changes in wording do not matter, and an answer saying essentially the same thing as the reference should be marked correct.

Two conditions make a generated answer incorrect. One is that a critical piece of information in the correct answer is missing from it. The other is a direct contradiction between the two answers.